**Where can I call the Messages API and have preserved thinking on every model that supports it?**

Five offerings list the complete set:

- The Claude API
- Claude Models on Google Cloud (Anthropic managed)
- Claude Models on Google Cloud (Google managed)
- Amazon Bedrock (bedrock-runtime)
- Microsoft Foundry (hosted on Anthropic)

Preserved thinking determines which earlier thinking blocks Claude can use when you send them back. The complete set is nine models: Claude Fable 5.2 and 5.1, Claude Mythos 5.2 and 5.1, Claude Opus 5.6 and 5.5, Claude Sonnet 5.6 and 5.5, and Claude Haiku 5.5. Read the parentheses carefully, since plain Amazon Bedrock and Microsoft Foundry (hosted on Azure) list fewer models.